Verified and cross-checked numbers ("accurate"), proper sources with clickable hyperlinks ("cited") and institutional-quality formatting ("professional") make up three of six standards for a research output. The other three are leading with numbers and metrics ("quantified"), giving specific data and examples rather than generic statements ("detailed") and meeting every minimum requirement ("comprehensive"). JPMorgan, Goldman Sachs and Morgan Stanley are named as the benchmark. These are the quality standards of initiating-coverage, the equity research initiation report skill in Anthropic's financial-services GitHub repository.